`_elements` and `_summary` are two FHIR search modifiers described in the pagination reference of the `fhir-developer` skill, which is part of Anthropic's Claude for Healthcare plugin. `_elements` returns only the specified fields, and its example asks for `name` and `birthDate`. `_summary` returns a summary view, and its example sets the value to `true`.

```
_elements=name,birthDate
_summary=true
```